Output from a completed Claude message batch reaches C# code as a stream of items, read in an asynchronous loop. In the Anthropic C# SDK, that loop takes the ID of the batch and looks like this:

```csharp
await foreach (var item in client.Messages.Batches.ResultsStreaming(batch.ID))
{
    if (item.Result.TryPickSucceeded(out var ok))
    {
        Console.WriteLine($"{item.CustomID} succeeded");
    }
}
```

The method to remember is `ResultsStreaming`, with the full suffix. Searching `client.Messages.Batches` for a shorter `Results` method finds nothing, because the SDK has none.